A recruiter at a biotech firm has a confirmed classification for a new lab specialist and asks what paperwork comes next. The worker-classification skill in the employment-legal plugin of Anthropic's claude-for-legal repository routes each outcome differently in the Next steps part of its analysis.

If the worker is confirmed as a W-2 employee, Claude points to another skill:

```
/employment-legal:hiring-review
```

That skill is run to review the offer letter, restrictive covenants and jurisdiction-specific requirements.

If the worker is confirmed as an independent contractor, no offer letter review is needed, but the written agreement should reflect terms supporting contractor status before the engagement starts. If the engagement is structured through a staffing agency or vendor entity, the company coordinates with that entity on the worker agreement, and no hiring review is needed. The worker-classification skill does not draft the contractor agreement itself.